A tool list that grows between requests is a common way to lose reasoning on Claude models with preserved thinking, Claude Fable 5.2 included, because thinking blocks are verified against the tools sent before them. Adding an ordinary tool after the conversation has begun is therefore ruled out. One kind of addition passes: the Claude API leaves a deferred, still unreferenced tool out of the prefix it compares. A late tool qualifies by being appended with `defer_loading: true`.